**Q: Five rounds of eval hill-climbing on our Claude app, three reps each, about $4 per pass. So $60 total?**

It comes to $72, because the baseline run counts too. The total cost of the loop is the baseline plus every planned round:

```
(N + 1) × R × $X
```

N is the number of rounds, R is the number of reps (repeat runs of the set), and $X is the cost of one pass at one rep. With your figures, that is (5 + 1) × 3 × $4 = $72. Check where the "about $4" came from, since the estimate should rest on real numbers and not a guess. Then use the total to agree on a spending ceiling with whoever owns the budget.